**In review I saw `ApiKey = Environment.GetEnvironmentVariable("MY_API_KEY")` on our C# Claude client. The author says that if the variable is missing, it falls back to the login profile. True?**

It does not fall back. In the Anthropic C# SDK, assigning the `ApiKey` property at all, even assigning null, stops `AnthropicClient` from reading an `ant auth login` profile. Make a missing variable fail loudly instead:

```csharp
AnthropicClient client = new() {
    ApiKey = Environment.GetEnvironmentVariable("MY_API_KEY") ?? throw new Exception("MY_API_KEY is not set")
};
```

Set `ApiKey` only when the application must use one specific key, and never by hardcoding the key's value. If the author wants the profile to be picked up, the fix is to leave `ApiKey` unassigned and write `AnthropicClient client = new();`.